A consultant notices that tables in her auto-generated slides sit right on top of a thin decorative line under the subtitle. She had assumed content could begin wherever the subtitle ended. The ppt-template-creator skill in Anthropic's anthropics/financial-services repository warns that the content area does not always start immediately after the subtitle placeholder, since many templates keep a border, line or reserved space there. Its recommended approach is to look at Layout 2 or a similar content layout that has an OBJECT placeholder and take that placeholder's `y` position as the content start. In the skill's example, the subtitle ends at y=1.38" but the OBJECT placeholder starts at y=1.90". The 0.52" gap is reserved, and no content should be placed in it.